**60 messages per second and about 1KB each**

Sixty messages per second is the ceiling on rate, and roughly 1KB is the recommended maximum size for a message. Delivery is best effort with no guarantee, and messages stay inside the session where they were sent. These figures are the ones that the partner-built Zoom plugin (in Anthropic's knowledge-work-plugins repository) gives in its Linux guide for the Zoom Video SDK command channel, the feature used for custom data exchange between participants.